Fishing-charter captains receive a weekly outlook written by an agent that asks for tide tables, then the marine forecast, then recent catch logs, one call after another. Nobody reads it until Monday, so the developer would like the Claude API's 50% batch discount, but the agent's back-and-forth doesn't fit.

Each batch request is single-shot: there is no tool loop in the middle of a batch, so Claude cannot ask for the tides and wait for an answer. Such a loop can sometimes be flattened. The developer's code pre-fetches the tides, forecast and logs up front and puts them all into one request, which is then batchable.

Flattening is an architecture decision, not a parameter to switch on. It changes how the model reasons, so the developer compares the flattened outlooks with the looped ones on an evaluation set before adopting it.